`SELF_HOSTED_AGENT_PROXY_TLS_TERMINATED_IN_FRONT` is an environment variable of Claude Code's self-hosted Agent Proxy, `false` by default. Setting it to `true` tells the proxy that a TLS terminator, such as a load balancer or another proxy, sits in front of it and ends the TLS connection.

```
SELF_HOSTED_AGENT_PROXY_TLS_TERMINATED_IN_FRONT=true
```

With this value, traffic from the terminator to the proxy's listener is plain HTTP. That traffic carries the credentials of runners and sessions, including the secret a runner starts with. Keep the hop on loopback, or on a private network that only the terminator can reach.